**Hey all, my lead asked me to get our Python backend onto a newer Claude API version. Where do I even start?**

Start with your dependency on the `anthropic` package. In the Anthropic Python SDK, the API version that requests use is tied to the SDK's major version: it's the one that was current when that major version was released. Moving to a new API version therefore means upgrading to a new major version of the SDK. Minor and patch updates within your current major version leave you on the same API version.

For example, SDK version 2.0.0 is the first to use API version `2026-10-21`. Anthropic's guide "Migrating to API version 2026-10-21" explains how to make that upgrade. Afterward, `print(anthropic.__version__)` confirms which release is loaded.